A project lead has volunteers ready to try a new AI tool next month, and she is deciding whether to involve the security team now or after the first results arrive.

For Claude Cowork, Anthropic's deployment guide is direct: run the security review before you pilot, and get it done before users are waiting on it. The reason is what the product touches. Claude Cowork reads local files and connects to enterprise systems.

The guide names three things a security team will want to understand: the data boundaries, the connector permission model, and the auditability options. She can put those three topics on the agenda of the review and schedule it ahead of the pilot's start date, so that her volunteers are not left idle while it finishes.